A helpdesk agent for a furniture retailer has a tool that fetches email attachments and returns their contents as base64, a text encoding of binary data. The agent runs on Claude Fable 5.1. Its developer spots a pattern: tickets about missing screws sometimes end in `stop_reason: "refusal"` just after that tool has been called. Her workaround so far is to reassign those tickets to staff.

A `refusal` stop reason shows that Claude Fable 5.1's safety classifiers blocked the request. Tools that put base64-encoded data into the model's context can trigger false positives, meaning blocks on benign requests, which fits what she sees in these tickets.

The recommended fix is to remove such tools. She should go through the agent's tool list, find each one whose output places base64 in Claude Fable 5.1's context, and take it out, starting with the attachment fetcher.